# Design note: how Claude Code handles shell commands during plan mode

Plan mode is the Claude Code permission mode in which Claude investigates and proposes changes before doing the work. Its file-tool edits are usually held until you approve the edit or the plan. Shell commands follow separate rules, and they matter because Claude runs commands to explore and a command run during planning is able to change files.

Three cases exist. Claude Code applies the first one that matches the session.

1. **An interactive terminal session with bypass permissions available.** Planning commands can run without review by the classifier and without a prompt. Since this case is checked first, it overrides the two below.

2. **Auto mode is available and `useAutoModeDuringPlan` is on.** Auto mode uses a classifier model that reviews actions in your place. The setting is on by default, so the classifier reviews shell commands rather than sending them to you, apart from some critical-path removals. From February 16, 2027, permission prompts can take over this review in some sessions.

3. **Auto mode is unavailable, or `useAutoModeDuringPlan` is off.** Any command that isn't in the built-in read-only set asks for your approval. Enabling the sandbox's auto-allow mode doesn't remove these prompts.

The ordering has a practical consequence. Turning `useAutoModeDuringPlan` off puts you in the third case only if the first doesn't match. In an interactive terminal session where bypass permissions is available, commands can still run unprompted with the setting off.